The same login test has failed on and off for weeks, and a senior frontend engineer is tired of reading one report at a time. What she wants is an explanation of why it keeps happening and advice on what to do about it.

In the TestDino plugin from the GitHub repository anthropics/claude-plugins-community, the testdino-runs skill assigns this to one tool. It tells Claude to use `debug_testcase` "when the user wants root-cause analysis and recommendations across historical runs, not just a single-run snapshot."

The distinction is one of scope. The skill's flow uses `get_run_details` for one specific run, and `list_testcase` or `get_testcase_details` for deeper failure analysis. `debug_testcase` is the fifth and last step, used when the user wants historical debugging context for a failing test. Her request to debug the login testcase with its history matches that step.